**Briefing: the RAG guide in Anthropic's Claude Cookbooks**

Anthropic's GitHub repository anthropics/claude-cookbooks includes a guide titled "Retrieval Augmented Generation with Claude". It sits at `capabilities/retrieval_augmented_generation/`, within the Capabilities directory, a collection of guides that each explore one capability of Claude in depth. The guide teaches how to enhance Claude's capabilities with domain-specific knowledge using Retrieval Augmented Generation, abbreviated RAG.

*What it covers.* According to the index in `capabilities/README.md`, the guide demonstrates how to build a RAG system from scratch, optimize its performance and create an evaluation suite. That index also says readers will learn how techniques like summary indexing and re-ranking can significantly improve precision, recall and overall accuracy in question-answering tasks.

*How the folder is laid out.* The guide's README lists three items as its contents:

```
capabilities/retrieval_augmented_generation/
  guide.ipynb
  data/
  evaluation/
```

The notebook `guide.ipynb` is the main tutorial. The `data/` directory holds the data files used for examples and testing. The `evaluation/` directory holds the evaluation scripts.

*How evaluation works.* Those scripts use a tool named Promptfoo. The guide's own README does not give the steps for running them. It points instead to a second file, `evaluation/README.md`, inside the guide's folder, whose full path from the repository root is `capabilities/retrieval_augmented_generation/evaluation/README.md`.